**I assumed the budget `type` in Claude Managed Agents lets me pick between a warning and a hard stop. What are the choices?**

There is only one: a session budget's `type` (`Type` in C# and Go) is always `limit`, and the budget is a hard ceiling on the session's cost at public list rates. This Python call for the Managed Agents beta caps a session at $1.25, written as 125 cents:

```python
session = client.beta.sessions.create(
    agent=agent.id,
    environment_id=environment.id,
    budget={
        "type": "limit",
        "max_list_cost": {"amount": "125", "currency": "USD"},
    },
)
```

At the cap, the session pauses and goes idle. The model request that crosses the cap completes first, so the final cost can be a fraction higher. Most session samples need changes on Amazon Bedrock.